Business model context, key financial metrics, the competitor set and recurring watch items all differ from one company to the next. The venture capital firm Airtree brings these four kinds of company-specific insight in through a dedicated Skill, a workflow its staff built. It is separate from the firm's board meeting preparation Skill, and both run in Claude Cowork.